An accountant who automates spreadsheets opens a Command Prompt on Windows and pastes the CMD install command for Claude Code. His prompt shows `C:\Windows\System32`. The command ends with `curl: (23) client returned ERROR on write`, and nothing else is printed.

The CMD install command saves a file named `install.cmd` into whatever folder the prompt is in. This error, or `curl: (23) Failure writing output to destination`, means curl couldn't write that file. He may lack permission to write to a folder such as `C:\Windows\System32` or `C:\`. Moving to his home folder gives curl somewhere it can write:

```batch
cd /d "%USERPROFILE%"
```

From there he runs the install command again. This diagnosis applies only when no line beginning `Failed to ...` follows the curl error; he saw none, so the current folder is the thing to change.